**Finding the sessions of one agent or one agent version on Amazon Bedrock**

A developer who wants only the Managed Agents sessions that came from a particular agent can filter the beta Amazon Bedrock session list by that agent's identifier. Going a step further, to sessions from a single version of the agent, takes an integer version number in addition to the identifier; the version filter does not apply on its own. On `GET /anthropic/v1/sessions` these filters are the query parameters `agent_id` and `agent_version`.

```http
GET /anthropic/v1/sessions?agent_id=agent_011CZkYpogX7uDKUyvBTophP
```